**Does moving off Legacy Zero Data Retention onto customer-owned storage open a gap where Anthropic keeps more of our data than before?**

Not in the case of an existing workspace on Claude Platform that is on Legacy Zero Data Retention (ZDR) and is getting its first customer-owned bucket under Enterprise Frontier Safeguards (EFS, in beta). Until the storage change takes effect, Anthropic retains no more of that workspace's data than it did on Legacy ZDR. All of those conditions matter: Claude Platform, an existing workspace, Legacy ZDR, and the first bucket. Outside them, the general rule holds, and Sealed Safety Data might go to Anthropic-managed storage until new objects arrive in the bucket and 10 more minutes have passed.